# Code review: a Claude Code plugin manifest after a folder reorganization

A pull request edits `.claude-plugin/plugin.json`, the manifest of a Claude Code plugin. The folders `output-styles/`, `workflows/` and `themes/` still contain files that the author expects to load.

```json
{
  "name": "docs-kit",
  "metadata": { "enabled": false },
  "outputStyles": "./styles/",
  "workflows": ["./flows/publish.js"],
  "themes": "./appearance/",
  "experimental": { "evals": "./qa/" }
}
```

**On `outputStyles`.** This key replaces the default `output-styles/` scan. It takes a path or an array of paths to output style files or directories, so write `["./output-styles/", "./styles/"]` to keep both sets.

**On `workflows`.** Naming a single `.js` file is valid, and directories are too. The key replaces the default `workflows/` scan, though, so add `"./workflows/"` to the array or those workflows are left out.

**On `themes`.** A top-level `themes` key still loads, as does a top-level `monitors` key, but `claude plugin validate` warns about either. Move it to `experimental.themes`, which accepts theme files or directories and replaces the default `themes/` scan. The `experimental` object holds `themes`, `monitors` and `evals`, and their manifest shape may still change.

**On `experimental.evals`.** Correct as written, since the eval cases live in `qa/` and not in the default `evals/`. Anyone who passes `--eval-dir` to `claude plugin eval` overrides this value.

**On `metadata`.** Claude Code never reads this free-form object, which exists for the author's own data, so `"enabled": false` has no effect. Use `"defaultEnabled": false` to have the plugin start disabled when the user hasn't set it.

**Optional.** A `$schema` key holding a JSON Schema URL would give editors autocomplete, and Claude Code ignores it at load time.